While testing a book-club scheduling site, a developer logs in with his Claude account successfully, then opens the Claude Console and finds no record of a link between his account and the site. The login worked as designed. In Sign in with Claude (beta), Anthropic makes a sign-in connection, the record of a lasting link between an app and a user's Claude account, only when the user signs in and approves offline access. Offline access is what lets the app keep its access after the sign-in. A sign-in without it makes no connection, which explains the empty result. To get one, the test user signs in again and approves offline access. The tokens from that sign-in, and from every refresh afterwards, then belong to the new connection.